**How to run a compliance check with the Legal Productivity Plugin**

Anthropic's GitHub repository anthropics/knowledge-work-plugins contains the Legal Productivity Plugin, built for in-house legal teams. It is designed primarily for Cowork, Anthropic's agentic desktop application, and it also works in Claude Code. Its `/compliance-check` skill, defined in `legal/skills/compliance-check/SKILL.md`, reviews a proposed action, product feature, marketing campaign or business initiative and surfaces the applicable regulations, required approvals and risk areas.

**1. Confirm that the skill fits.** It is meant for launching a feature that touches personal data, for a marketing or product proposal with regulatory implications, or for learning which approvals and jurisdictional requirements apply before proceeding.

**2. Describe the plan.** The usage line is:

```
/compliance-check $ARGUMENTS
```

The argument hint is "<action or initiative to check>". One of the skill's sample descriptions is "We want to launch a referral program with cash rewards".

**3. Read the Summary first.** It gives one of three verdicts: "Proceed", "Proceed with conditions" or "Requires further review".

**4. Work through the remaining sections in order:**
- Applicable Regulations and Policies
- Requirements, each marked Met, Not Met or Unknown
- Risk Areas, each rated High, Med or Low and paired with a mitigation
- Recommended Actions, listed in priority order
- Approvals Needed
- Further Review Recommended, which names areas where outside counsel or specialist review is advised

**5. Have the result reviewed.** The skill states that it assists with legal workflows but does not provide legal advice. Qualified legal professionals should review its assessments, and current requirements should always be verified with authoritative sources, because regulatory requirements change frequently.